Whenever the support playbook changes at his software company, Ravi has to bring the instructions on a Claude Tag Bundle into line with it. He would rather have the PHP job that publishes the playbook handle this, and also confirm what the Bundle currently says.

Version 1.9.0 of the Anthropic PHP SDK, released on 2026-11-16, made both steps possible. It added Update Bundle, the operation that sets a Claude Tag Bundle's instructions, and it began returning instructions on the Bundle object. Ravi's job can compare the instructions returned on the Bundle with the new playbook text and call Update Bundle when they differ.

Two conditions apply. The job needs SDK version 1.9.0 or later, and the Claude Tag endpoints, which the SDK first added in version 1.3.0 on 2026-10-23, are for Claude Enterprise organizations.